To avoid refused requests when a live Claude Platform workspace switches to Enterprise Frontier Safeguards (EFS), finish the preparation first. Traffic that doesn't belong to the workspace's customers has to move elsewhere. For the customers themselves, obtain approval of their user profiles and start sending the IDs. Order matters because, after EFS is enabled, Anthropic can turn away any request with no approved user profile ID.